Tomasz staffs an IT help desk, and two tickets arrive together. One employee says PowerPoint's Claude sign-in stopped and asked her to type something. A colleague at a subsidiary says his sign-in ended with an error about a missing model. The tickets look unrelated.

Both usually have the same cause: the Claude for M365 add-in could not find Claude models when it connected. The symptom depends on the connection path that the IT admin chose at deployment.

* Through an LLM gateway (a service such as LiteLLM, Portkey, or Kong that routes requests to a provider), sign-in usually stops at an "Enter model name" screen.
* On Bedrock direct, Vertex AI direct, or Foundry direct, where the add-in calls the cloud provider itself, the connection error usually starts with "No Claude model" or "Model unavailable".

Tomasz should find out each user's connection path first, because the checks differ by path.